**Tool Reference: BoldTrail Plugin for Claude**

The BoldTrail plugin connects Claude to a BoldTrail account for real estate work. Its listed tools include the following, grouped here by area.

**Contacts and communication**
- `getContacts`, `getFullContactDetailsById`, `getContactActivityStream`
- `createContact`, `addNoteToContact`
- `sendEmailToContact`, `bridgeCallToContact`

**Campaigns**
- `listCampaigns`, `assignCampaignToContact`

The plugin is able to find BoldTrail Smart Campaigns and assign one to a contact.

**Tasks, appointments and `coach`**
- `createTask`, `completeTask`, `getTasks`
- `getAppointments`
- `coach`

**Property search alerts**
- `createSearchAlert`, `getSearchAlerts`, `deleteSearchAlert`, `goToSearchAlertsPage`

For a given contact, the plugin can review existing property search alerts, switch them on or off, change them or delete them. It can also return a link for setting one up in BoldTrail. These abilities concern a contact's alerts only; searching property listings is not available through the plugin.

**Ponds and offices**
- `createPond`, `listPonds`, `getPondContacts`, `getNonPondContacts`
- `listOffices`, `getOfficeMembers`

A pond is a shared lead pool in BoldTrail. Besides ponds, the plugin works with offices and the members of those offices.

Users do not have to name these tools. The plugin is meant for working the BoldTrail database in plain language, so a request can be phrased as, for example, "show this contact's search alerts" or "list my ponds".